**Q: Okay, so I got Google Calendar working in Claude and honestly I love it. My team uses a few other tools, though. How would I get Claude talking to one of those?**

Use the same place where you found Google Calendar: the Connectors directory in claude.ai, at https://claude.ai/customize/connectors. A connector is the link between Claude and an outside service. Look through the directory for a connector that matches the service you want, and connect it from there. For email, the Gmail connector lets Claude search and analyze your messages, and for files, the Google Drive connector lets Claude search and read what's in your Drive. For any other service, search the directory for its connector and add that one.